**Which `oauth_scope` values can I give a federation rule from code?**

Two: `workspace:developer` and `workspace:inference`. Through the Claude API, a Workload Identity Federation rule's `oauth_scope` can't be anything else. A CI deployment rule written with Anthropic's Terraform provider, for instance, sets this inside `anthropic_federation_rule`:

```hcl
oauth_scope = "workspace:developer"
```

That scope lets the workflow manage resources inside the workspace, but not organization resources. Rules with any other scope, `org:admin` being one, are managed in the Claude Console. So if a pipeline has to manage organization resources, create its `org:admin` rule in the Console, and target a service account whose `organization_role` is `admin`.